Viktor, a QA lead, is investigating an odd result from a Claude Code subagent. He suspects the final answer came from a different model than the one the subagent began with, and he has been rerunning the task to try to catch it.

The OpenTelemetry event `claude_code.subagent_completed`, logged when the subagent returns its result, records this with three attributes:

- `model` is the model the subagent was resolved to run.
- `final_model` is the model that produced the subagent's final response. It differs from `model` after a mid-run switch such as a fallback.
- `model_swapped` says whether more than one model served the subagent's requests.

Viktor finds the event for the run in question and compares `model` with `final_model`. To see how common switches are across his team, he filters on `model_swapped`. When attributing a final response to a model, he uses `final_model`.